Staff at a veterinary clinic complain that their scheduling assistant, which runs on `claude-opus-5-6`, goes quiet during long calendar rebuilds. Status remarks are missing, and questions typed mid-task seem unanswered.

The rebuild uses async tools on the Messages API, where a slow call gets a `status: "running"` result and Claude calls the wait tool when it has nothing else to do. Two gaps explain the silence. Text that Claude writes before a `wait` call doesn't always arrive as a `text` block. And when a user message arrives while Claude is calling other tools, the reply often doesn't reach the application. Anthropic recommends a text that asks Claude to reply, but it is appended to the answer to a wait call, and here no such answer exists.

If the staff message can wait, the application keeps it until Claude calls only `wait` or ends its turn.